**How to show a subagent retry indicator with the TypeScript Agent SDK**

When a subagent hits an API error such as a rate limit or overload, it waits out a backoff before retrying. The TypeScript Agent SDK reports this on `tool_progress` messages for the Agent tool that are not heartbeats (the liveness frames marked `heartbeat: true`). On those messages, `subagent_type` names the running subagent type, such as `general-purpose`, and `subagent_retry` is present during the wait, one message per retry attempt. Both fields require Agent SDK v0.3.214 or later.

1. Key the indicator by `parent_tool_use_id`, which is unique per subagent. Parallel subagents from one assistant turn share `tool_use_id`, so that key lets one subagent's update wipe another's indicator.
2. Write your own text. `error_category` is a token, not display text. Its values are `rate_limit`, `overloaded`, `authentication_failed`, `server_error`, `cloud_credential_error` and `unknown`. Later releases can add values, so treat anything unfamiliar as `unknown`.
3. Clear the indicator when a later `tool_progress` for the same key has neither `subagent_retry` nor `heartbeat: true`, or when the tool's result message arrives.

```typescript
import { query } from "@anthropic-ai/claude-agent-sdk";

const texts: Record<string, string> = {
  rate_limit: "Rate limited, retrying",
  overloaded: "Service busy, retrying",
  unknown: "Retrying after an error",
};
const retries = new Map<string, string>();

for await (const m of query({ prompt: "Review the repo" })) {
  if (m.type !== "tool_progress" || m.parent_tool_use_id === null) continue;
  if (m.subagent_retry) {
    const text = texts[m.subagent_retry.error_category] ?? texts.unknown;
    retries.set(m.parent_tool_use_id, text);
  } else if (!m.heartbeat) {
    retries.delete(m.parent_tool_use_id);
  }
}
```

This loop covers the `tool_progress` rule only, so the application must also delete the entry on the tool's result message. `subagent_retry` additionally holds `agent_id`, `attempt`, `max_retries`, `retry_delay_ms` and `error_status` (a number or `null`). The counters should not drive clearing, because `attempt` can exceed `max_retries` under persistent retry.